To tell a running session what to work on, wrap the instruction in an event instead of appending it to a `messages` array. Claude Managed Agents (beta) expects the shape `{"type": "user.message", "content": [{"type": "text", "text": task}]}`. The Python migration example first opens the stream with `client.beta.sessions.events.stream(session.id)`, and only then passes the event to `client.beta.sessions.events.send()`.

```python
task = "List the files in the working directory."
task_event = {"type": "user.message", "content": [{"type": "text", "text": task}]}

with client.beta.sessions.events.stream(session.id) as stream:
    client.beta.sessions.events.send(session.id, events=[task_event])
```